**Haiku 4.5 in Claude Code**

Haiku 4.5 joined the Claude Code model selector in version 2.0.17. When selected, it automatically used Sonnet in plan mode and Haiku for execution, an arrangement the changelog described as "SonnetPlan by default". Third-party providers, Bedrock and Vertex, were not automatically upgraded yet in that release. Their users could upgrade manually by setting `ANTHROPIC_DEFAULT_HAIKU_MODEL`. Claude Code 2.0.21 then added Haiku 4.5 as a model option for Pro users.